**Q: `allowed_callers` takes any code execution version string, yes? I was going to pass `code_execution_20250522`.**

That one isn't permitted. On the bash and code execution tool definitions in the beta Claude Messages API, `allowed_callers` is an optional array limited to four values: `"direct"`, `"code_execution_20250825"`, `"code_execution_20260120"` and `"code_execution_20260521"`.

The mix-up is easy to make because `code_execution_20250522` is a real tool `type`. It is simply missing from the caller list, even on the `code_execution_20250522` definition itself. The same four values apply to both bash versions and all four code execution versions. Here is a bash entry using two of them:

```json
{
  "type": "bash_20250124",
  "name": "bash",
  "allowed_callers": ["direct", "code_execution_20260120"]
}
```